Mei's script sends one research question, receives one response, and prints it. For hard questions the response shows plenty of searching but no final answer, and she has been logging these cases as failures.

They are checkpoints. With server-side tools in the Claude Messages API, such as `web_search`, `web_fetch` and `code_execution`, one API call can run many tool iterations internally and then return with `stop_reason="pause_turn"`. The client appends the response content as an assistant turn and calls again until `stop_reason="end_turn"`. In the Python SDK, where `request` holds her parameters and `request["messages"]` is the `messages` list:

```python
for turn in range(100):
    with client.beta.messages.stream(**request) as stream:
        response = stream.get_final_message()
    messages.append({
        "role": "assistant",
        "content": [b.model_dump(exclude_none=True) for b in response.content],
    })
    if response.stop_reason == "end_turn":
        break
```

The Claude Cookbook's agentic search harness also continues after `max_tokens` and raises an error on any other stop reason.